Responsibility for the content of "AI Fluency: Framework and foundations," a course on Claude Academy, stays with its human authors even though Claude 3.7 helped produce it. The model's help covered developing structure, designing resources and exercises, and drafting, critiquing, editing and rewriting content. The humans took all final decisions and put everything generated by or co-created with AI through validation, editing, and curation. The course makes this disclosure in its AI diligence statement.